**Q: Our seat tier and directory group lists in the Claude for Government Admin Console are long. Is there a faster way than scrolling, and where are the tiers we don't use?**

Both points were addressed in Claude for Government release 2026.12.16.1, which improved the Admin Console's lists of seat tiers and directory groups. Long dropdowns got a search box, and the tiers and groups that your organization uses were moved to the front of the list. To see the tiers that your organization has no seats on, go to the **Tiers** page and use the switch below the list, which shows them.